"Zoom Recording Export + Re-Transcription" is a scenario in the `scribe` skill of the partner-built Zoom plugin for Claude, covering Zoom-managed recordings that are downloaded and transcribed again. The skill gives three typical reasons for doing this. A team may need its own retention or search pipeline, may need transcript settings that differ from the Zoom-managed defaults, or may want to enrich the recordings with its own summarization or tagging flow.